The founder of a small software company has chosen her first sales hire and is going back and forth with him about pay. She wants to know where this sits in the hiring process and what happens once he says yes. The last two stages of the `recruiting-pipeline` skill, which belongs to Anthropic's HR plugin in anthropics/knowledge-work-plugins, describe it. Offer is the stage of extending the offer, and its key actions are the comp package (the compensation package) and negotiation. Accepted means that the offer has been accepted, and its key action is the transition to onboarding. The pay discussion keeps the candidate in Offer for as long as it continues. When he agrees, he moves to Accepted, the final stage, and the founder's attention shifts to onboarding him.